For a community choir, a concert-planning agent needs a scratch notebook it can edit and a sheet-music catalogue it should only look through. The developer expects to whitelist both folders and build special lookup commands. With memory stores in a Claude Managed Agents self-hosted environment, the SDK worker handles this. `EnvironmentWorker` adds every store directory under `/mnt/memory/` to the file tools' `allowed_roots`, so the agent works on memories with the ordinary `read`, `write`, `edit`, `glob` and `grep` tools. A store attached with `access: "read_only"` is added to `read_only_roots`, which suits the catalogue. Attachment happens at session create, with up to 8 stores per session:

```python
resources=[{"type": "memory_store", "memory_store_id": ..., "access": "read_only"}]
```

Mounting requires the Python, TypeScript or Go SDK worker. The `ant` CLI worker and the C#, Java, PHP, Ruby and Rust SDKs do not mount stores.